Nadia, a technical writer, switched on Claude Code's Bash sandboxing and assumed that everything Claude did was now confined. Then Claude fetched a web page from a site she had never put on the sandbox's allowed list.

Sandboxing has a defined scope: the shell commands Claude runs with the Bash, PowerShell, and Monitor tools, and the programs those commands start. Claude's file and web tools, such as Read, Edit, Write, WebFetch, and WebSearch, run outside the sandbox and follow permission rules. The page came through WebFetch, so Nadia's permission rules governed it, and those rules are where she controls these tools.

Two more things run unsandboxed: apps that Claude controls through computer use, and the git commands Claude Code runs for features such as worktrees.